A public library's events calendar gets filled by hand: staff copy dates from the websites of authors and community groups. A developer wants Claude to read those pages instead. The library's Claude deployment is on Microsoft Foundry, hosted on Azure, and the developer is unsure which model and tool version to plan for.

The web fetch tool handles the page reading. On Azure-hosted Foundry deployments it is available through the Messages API with all models, so the model choice is open. The version choice is not: only `web_fetch_20250910`, the basic fetch, is supported. Add it to the request's `tools`:

```json
{"type": "web_fetch_20250910", "name": "web_fetch", "max_uses": 5}
```

Three features of later versions are unavailable there: cache bypass, response inclusion, and dynamic filtering, in which Claude runs code to discard irrelevant content before it reaches the context window. The `max_content_tokens` parameter guards against unexpectedly large pages.